**Troubleshooting: a stored session will not resume on another host**

*Applies to Claude Agent SDK applications that pass a `SessionStore`, the adapter that mirrors transcripts to your own backend.*

**Symptom: entries are in the backend, but the second host does not find the session.** Compare the two working directories. Stored transcripts are addressed by a `SessionKey`, whose `projectKey` encodes the working directory. Resume or continue from a directory that matches the one the original run used.

**Symptom: the hosts cannot share a directory path.** The TypeScript SDK, v0.3.234 or later, offers an alternative. Set `CLAUDE_CODE_PROJECT_DIR_NAME` beside `CLAUDE_CONFIG_DIR` in the query's `env` option, and the SDK keys that query's entries, along with its `resume` and `continue` lookups, by the name you gave. Standalone helpers such as `listSessions` and `deleteSession` accept no `env` and read the process environment, so put `CLAUDE_CONFIG_DIR` and the same name in the host process environment too.

**Symptom: `continue: true` throws.** Check whether the store defines `listSessions(projectKey)`. `query()` and `startup()` call that method for `continue: true` and throw when it is undefined. It must return entries shaped `{ sessionId, mtime }`. The same omission makes the `listSessions({ sessionStore })` helper throw, unless the store implements `listSessionSummaries`.

**Check: what `load` does, and when.** The SDK calls `load` before the subprocess spawns, either because `resume` is set or because `continue: true` has resolved the newest session in the store. It also calls `load` once per session when listing falls back from `listSessionSummaries`, so calls outside a resume are expected in that case. If the backend has no record of the session, the method must return `null` in TypeScript or `None` in Python.